**Q: Our ops dashboard shows a "needs attention" badge whenever a Managed Agents session turns idle. Will it still catch approvals on sessions that use async tools?**

Not reliably. Async tools let the agent in Claude Managed Agents keep working while its tool calls run. A session created with them stays `running` as long as anything besides the waiting call can continue, so an approval can sit unanswered while the status never changes.

Both idle signals are affected: the `session.status_idle` event on the stream and the `session.status_idled` webhook might never come for that call. Drive the badge from the tool-use events instead, for example one whose `evaluated_permission` is `ask`. To learn whether a given session needs this treatment, check the `async_tools` field on the session response.